**Q: Am I right that the Claude Agent in JetBrains IDEs runs on the same technology as Claude Code?**

Yes. JetBrains built Claude Agent on Anthropic's Claude Agent SDK, and that SDK is the same underlying technology that powers Claude Code. Anthropic's case study on JetBrains describes Claude Code as a leading standalone agent, whereas Claude Agent works natively inside JetBrains IDEs such as IntelliJ IDEA and PyCharm. Denis Shiryaev, Group Product Manager at JetBrains, described the choice of foundation this way: "We're excited to build off Anthropic's Agent SDK to power our Claude Agent, and to make this natively available to our developers."